**Q: I assumed Claude asks permission before every single step of a task. A coworker says it just goes ahead. Which is it in the new Claude Enterprise setup?**

Each of you is partly right. In unified Claude, where chat and Cowork are one experience for Claude Enterprise, the default depends on where the action happens. Inside its cloud workspace, Claude works on files and code on its own. For actions outside that workspace, it asks you before most of them, though not necessarily all. Whether you can change this default is not up to you alone: your organization decides that. You also review what Claude makes before you use or share it.